**Ceilings and one-way settings in Claude Code**

Some Claude Code controls work in a single direction, and others have a fixed upper bound. Three examples come from versions 2.1.311 (October 26, 2026) and 2.1.312 (October 27, 2026).

Compaction is the step in which Claude Code replaces a long conversation with a summary. The variable `DISABLE_COMPACT` turns it off. Version 2.1.311 restricted what this variable can do when it is set in a settings file or through a mod's `$.env.set`: from those two places it can only turn compaction off, and it cannot turn compaction back on.

The size of the automatic compaction window follows a similar rule. `CLAUDE_CODE_AUTO_COMPACT_WINDOW` sets a window, and a subagent has its own `autoCompactWindow` value. Before 2.1.312, the subagent's value had no effect on the window set by the variable. Version 2.1.312 let it lower that window. Raising is still not possible, so a subagent value larger than the variable's window leaves the window as it was.

Hooks received a numeric ceiling in 2.1.312. Prompt hooks and agent hooks were limited to 24 running at a time in one session, and hooks run for sub-agents count toward the same 24. On top of these, at most 12 more may run that have waited longer than their event's timeout. The release also set a floor for the hook `timeout` value: anything under 1 second began to count as 1 second. A hook configured for half a second therefore gets a full second.